A second-year graduate student has convinced herself that her experiment is likely to work. Her committee then asks a different question: if it does work, how much will it matter, and by what measure? She has no ready answer.

Anthropic's GitHub repository anthropics/knowledge-work-plugins has material for this problem. Its bio-research plugin contains a skill called scientific-problem-selection, and one of that skill's reference files is `03-optimization-function.md`, titled "SKILL 3: Optimization Function Selection." It helps scientists articulate how their project should be evaluated and define what success means.

The file divides the work between two axes. Skill 2 deals with likelihood of success, the X-axis, which the student has already thought through. Skill 3 deals with impact if successful, the Y-axis, which is the question her committee raised.